Members may have Claude Science app work saved on their computer, and one organization setting lets them add that work to Claude. A different setting lets members switch on auto-review in Claude Science. The Claude Compliance API tracks both through `GET /v1/compliance/activities`, as entries under `updates` in a `ClaudeOrganizationSettingsUpdated` activity. A change to the saved-work setting is typed `claude_science_saved_work_import_enabled`, while a change to the auto-review setting is typed `claude_science_auto_review_enabled`.